**Worked example: preparing an npm release in Cowork on an individual plan**

Dana maintains a small npm package and asks Claude, in a Cowork task on her computer, to install the dependencies, audit them and publish a new version. The task's shell commands run in a virtual machine (VM), so her network settings decide whether they can reach the registry.

She opens **Settings > Capabilities**, turns on **Use the internet while making files**, and clicks **Manage** beside **Allowed websites**. Her plan has that option; on the Free plan, the switch appears with no **Allowed websites** entry. She sets **Which sites to allow** to **Standard download sites only**, the level that Team and Enterprise admins see as **Domain allowlist** set to **Package managers only**. Commands can now reach common package registries and `github.com`, on top of `anthropic.com` and `claude.com` hosts and any domains under **Add a website**.

The install works, and so does `npm audit`. The publish step fails, and npm prints only this:

```text
403 Package registry is download-only
```

That line is the short form of the message that publish commands get:

```text
Package registries are download-only inside Cowork: publishing, unpublishing and account changes are blocked. Run those commands in a terminal on your own computer.
```

The result is expected. In a task, `registry.npmjs.org`, `registry.yarnpkg.com` and `crates.io` allow package installs and `npm audit` while refusing publishing, unpublishing and account changes, unless **Which sites to allow** is **Any website** or an organization's **Domain allowlist** is **All domains**. Dana reviews Claude's changes and publishes from her own terminal. She doesn't treat the block as her only safeguard for data in the VM, because these limits aren't a security boundary.